**Questions and answers on the Antwork plugin for Claude**

**Which networks does Antwork work with?**
The Antwork plugin in the Claude marketplace supports 14. They include Instagram, TikTok, YouTube, Pinterest, Facebook, LinkedIn, X, Threads, Bluesky and Mastodon. Discord, Telegram, Slack and Google Business Profile complete the list.

**What does the plugin add for social-media work?**
It adds skills for post ideas, brand voice, variations on what went viral, repurposing one piece across platforms, content calendars, campaigns, analytics and audits. It also adds 5 audit agents.

**Can the audit show whether an important channel is missing?**
That falls to the `antwork-growth` agent, which owns the Platform Coverage & Growth dimension of the Antwork audit. Missing high-value channels are part of its remit, together with which platforms are connected and healthy, campaign usage and repurposing.

**Does anything check the wording of posts?**
The `antwork-content` agent does, as owner of the Content Quality dimension. It considers how strong the hook is, whether a CTA (call to action) is present, how hashtags are used, whether the text fits the character limit, and whether the actual copy contains AI "tells".

**Is brand voice part of the audit too?**
Yes. Voice Consistency is a separate audit dimension, and the `antwork-voice-analyst` agent owns it. One thing that this agent examines is whether each account's posts read as the work of one recognizable author.